# How to Roll Out Claude Science on a Team or Enterprise Plan

Claude Science is Anthropic's local application for scientists. These steps cover licensing, access, integration and usage.

1. **Start from your existing plan.** There is no separate license to buy and no free tier. Claude Science draws down from the usage limits of each user's Claude plan: Pro, Max, Ultra, Team, or Enterprise. Academic and nonprofit research labs can ask the Anthropic account team, or check the life sciences solutions page, about eligibility for a subsidized Team plan.

2. **Use the identity controls in the plan.** Team and Enterprise include SSO via SAML, SCIM for user provisioning, role-based access controls, and admin-managed plugin and skill marketplaces. The same admin console governs Claude Science.

3. **Enable the capability.** On Team, an admin turns it on under capabilities settings. On Enterprise, the admin first scopes it to specific groups through a role that has the Claude Science permission, and then enables the capability.

4. **Connect the lab's systems.** Claude Science is MCP-native, so any MCP (Model Context Protocol) server connects, whether that is Benchling, an internal LIMS, a data warehouse, or a ticketing system. Skills can wrap internal APIs. Connectors authenticate as the end user and respect project-level and folder-level entitlements, which limits the agent to what the scientist can already access.

5. **Plan usage limits.** The product is token-intensive. Scientists routinely run several long agentic analyses in parallel, and heavy users consume at a rate comparable to heavy Claude Code use. Anthropic says to expect heavy individual users to need Max- or Ultra-tier limits.

6. **Show users the meter.** Consumption is visible inside the application under Settings → Usage.